Choosing the 1-hour cache duration for Claude API prompt caching pays only when pauses are frequent enough. Anthropic compared it with the 5-minute default at two pause rates. Where 1 turn in 10 arrived after a pause, staying on the default cost 54% more. Where 1 turn in 20 did, the two durations cost about the same. Quality is unaffected. On latency, the measurement comes from earlier models, on which the 1-hour cache stayed warm after a pause.